The Anthropic account team answers questions on four topics for Enterprise Frontier Safeguards (EFS, beta) on Google Cloud's Agent Platform: storage, keys, Transcripts, and Safety Cases. The reason is that the other EFS documentation pages describe the Claude Console. The account team is also the party that a customer contacts for EFS access and for the setup guide on this platform.